Rafael once pasted an access token into a config file that ended up in a shared repository. Now a site reliability engineer at a media company, he wants to know whether a sample triage agent will make him copy secrets around again.

The Sentry triage quickstart for Claude Managed Agents does not. Its script `oauth_setup.py` opens a browser authorization, obtains the Sentry OAuth grant with PKCE, and writes the access and refresh tokens straight to the vault, where Anthropic's platform keeps the credential. No Sentry token goes into `.env`, a command-line argument or the agent prompt.

The script creates the credential with the first of these `ant` CLI commands and probes it with the second:

```
ant beta:vaults:credentials create
ant beta:vaults:credentials mcp-oauth-validate
```

Rafael does not call the script himself; `./agents/setup.sh` runs it.